**Where does a Skill actually execute when I call Claude over the Messages API?**

*Curious more than stuck. My Skill bundles a couple of scripts, and I can't picture what machine they run on. My server? And what does the code execution tool have to do with any of this?*

With the Messages API, Agent Skills run inside the container that belongs to the code execution tool. That answers your second question as well: the tool provides the place where Skills run, so it has to be part of any request that lists Skills in `container.skills`. Your scripts are subject to the Claude API's runtime limits. They get no network access, and they can use only pre-installed packages, with no installation during execution.